Quantitative survey analysis in the synthesize-research skill (Anthropic's product-management plugin, GitHub repository anthropics/knowledge-work-plugins) covers five checks. Response rate asks how representative the sample is, since low rates may introduce bias. Distribution looks at the shape of responses. Segmentation breaks responses down by user segment, because aggregates can mask important differences. Statistical significance calls for caution about drawing conclusions from small differences in small samples. Benchmark comparison sets scores against industry benchmarks or previous surveys.